**`hooks` and `httpHookAllowedEnvVars`**

`hooks` is the Claude Code setting that runs your own commands, called hooks, at points in Claude Code's lifecycle. `httpHookAllowedEnvVars` limits which environment variables HTTP hooks can put in headers. Both belong to the hooks and automation group and have the scope `Any file`, so user, project, local, and managed settings all accept them.